An agent's web fetch is not reaching a site that the developer expected it to reach in a Claude Managed Agents session. More than one control deserves a look, because the organization's Console web settings and `allowed_hosts` both apply within a session. The controls aimed at domains for web search and web fetch are `allowed_domains` and `blocked_domains`. Those two have validation errors of their own, and mid-session changes have specified behavior.